**What does the Cue — Beyond Slides plugin actually make?**

Cue — Beyond Slides is a plugin listed in the Claude marketplace, and its job is to turn notes into presentation material. The listing names three kinds of output built from notes: animated presentations, pitch decks and workshop slides. It adds that the plugin also supports print-ready documents, so slides are not the only thing it produces. The starting point in the plugin's description is a set of notes, which could become an animated presentation, a deck for a pitch or slides for a workshop.